**`EnabledSaffron` update (Compliance API)**

`EnabledSaffron` is one of the objects in the `updates` array of a `claude_user_settings_updated` activity from the Claude Compliance API (`GET /v1/compliance/activities`). It means that the user's own memory setting changed in the organization that the event names. The setting, `enabled_saffron`, is recorded when it is saved for one organization. A value that is missing or null signals that the user's stored settings don't decide memory, so the default applies. Whatever the user's value is, the organization's settings can keep memory off.